Every call failing with identical text is the symptom of a disabled account setting on Claude Platform on AWS. The returned text reads:

```text
Outbound web identity federation is disabled for your account
```

The remedy is a one-time step whose scope is the AWS account: perform it once per account. That step is an `aws iam` command that enables outbound web identity federation:

```bash
aws iam enable-outbound-web-identity-federation
```